**Filing and editing Linear issues**

Two inputs are mandatory when filing a new Linear issue: `teamId` and `title`. Twelve more may be supplied: `description`, `priority`, `stateId`, `assigneeId`, `labelIds`, `projectId`, `cycleId`, `parentId`, `estimate`, `dueDate`, `subscriberIds` and `sortOrder`. The linear-api skill in claude-tag-plugins gives this list for the Linear GraphQL mutation `issueCreate(input)`. Editing an existing issue means sending any subset of the same fields to `issueUpdate`, and many issues are created or updated at once with the batch mutations.

```graphql
issueUpdate(id, input)
issueBatchCreate(input: {issues: [...]})
issueBatchUpdate(ids, input)
```